# Briefing: What a Change Block Contains in the Single Loop Plan

**Subject.** The Changes part of `skill/templates/PLAN.md` in Anthropic's single-agent-loop-kit, a starter kit for moving a router and its subagents toward one agent loop.

**Structure.** Every change gets a block of its own, copied from the template and filled in as the change is made. The heading has this shape:

```markdown
### Item <n>: `<change>` (variant `<vN>`, branch or commit)
```

**Opening evidence.** The first entry is the table from `compare.py`, setting the new variant against the last kept variant. Tokens used appear next to the estimate. The plan's starting measurements live elsewhere, in its Evals part, where the variant `baseline` is recorded by tasks complete, by latency, tokens and model calls per task, and by how far the score moved between reps.

**Entries in the body.**

- Tasks whose score changed, each with a cause taken from the trace.
- Tasks that took a different route with the same score, and the cost of the new route.
- Edits made to the main agent's prompt and tool list.
- Checks that used no model, such as unit tests and direct tool calls.
- Reruns, if there were any, with the variant names, the commit each side ran on, and each task over all reps.
- Whatever was skipped or not measured.

**Close.** The block finishes with two lines:

```markdown
- Decision (who, when): keep / fix / revert
- Left open after the decision:
```

The decision line names the person who decided and the time, and the last line preserves anything that the decision did not settle.